**Q: Does enabling OpenTelemetry change anything about data retention, either for plain Messages calls under zero data retention or for Managed Agents?**

For Messages API requests, zero data retention and Full content tracing (the mode that puts prompts and responses in spans) work together. The Claude API keeps the exported content in memory only, and only until it has delivered that content to the destination. From there, your observability platform stores it under its own access and retention settings.

Claude Managed Agents is a separate case. It isn't eligible for zero data retention, and its data retention stays as it was when you turn on OpenTelemetry.